**`student_materials` in K-2 oral lessons**

`student_materials` is a student-facing document that Anthropic's `k12-lesson-plan-creation` skill can emit, and the skill's ELA reference says that some K-2 lessons often go without it. These are phonemic-awareness or oral-language lessons: RF.\*.2, RF.\*.3 phonics warm-ups and listening comprehension. Students in such lessons hold response cards or nothing. When the document is left out, the skill tells Claude to say so in the lesson plan's Materials line and again in its message to the teacher.